For a report that runs over more than one page, content is collected in a list and built in one call at the end:

```python
from reportlab.lib.pagesizes import letter
from reportlab.platypus import SimpleDocTemplate, Paragraph, Spacer, PageBreak
from reportlab.lib.styles import getSampleStyleSheet

doc = SimpleDocTemplate("report.pdf", pagesize=letter)
styles = getSampleStyleSheet()
story = []

story.append(Paragraph("Report Title", styles['Title']))
story.append(Spacer(1, 12))
story.append(PageBreak())
story.append(Paragraph("Page 2", styles['Heading1']))
story.append(Paragraph("Content for page 2", styles['Normal']))

doc.build(story)
```

The `story` list holds styled text, spacing and page breaks, with the named styles taken from `getSampleStyleSheet()`. The classes involved, including `SimpleDocTemplate`, belong to `reportlab.platypus`, which Anthropic's `pdf` skill (`skills/pdf/SKILL.md` in anthropics/skills) uses for multi-page documents.